A special education co-teacher moves among three tables during work time and needs to see at a glance how the support for one group differs from the next. Reading three long paragraphs in a row while students wait would not work for her.

Anthropic's `k12-lesson-plan-creation` skill has a rule for this kind of content, which its output contract calls parallel variants. These are alternative versions of the same thing: per-group supports, per-phase differentiation and tiered look-fors.

The contract requires parallel variants to sit side by side for comparison, at about 25 words or fewer each. They never appear as back-to-back multi-sentence paragraphs. In her plan, the supports for each table would therefore appear next to one another as short entries. The rule is one of the brevity requirements that apply to every document in the package.